Three departments of a music school, scheduling, instrument loans and recitals, each have MCP servers that Claude reaches. A script shared on a forum included the key used to automate the setup. The developer reasons that only the key leaked, so the per-department credentials can be left alone.

The leak response says otherwise. Each department runs a research preview MCP tunnel in Claude Enterprise with a **Beta token**, and the leaked item is a Tunnels API key. When such a key could be exposed, each tunnel's Beta token is treated as exposed too.

An Owner first revokes every active key on the **Tunnels** page with **Manage keys** under **Tunnels API**. The Owner then rotates all three Beta tokens, which have no **Revoke**, and contacts the Anthropic account team. Rotation disconnects the tunnel clients that use each token. A check of each tunnel follows.